**Marking queries as trusted for Claude to reuse**

Letting members mark queries as trusted, so that Claude can reuse them, is the job of the Claude Data certified queries setting. When an organization changes that setting, the activity feed of Anthropic's Compliance API (`GET /v1/compliance/activities`) gives the old state in `previous_value` and the new state in `current_value`, each a boolean, null, or absent. Search the `updates` array of `ClaudeOrganizationSettingsUpdated` activities for the type `claude_data_certified_queries_enabled`.